# Questions and Answers: AI in Quantium's Training and Coaching

Quantium, a data analytics and AI consultancy, applied AI to staff development as part of its adoption of Claude. The answers below follow Anthropic's case study on the company.

**What are Quantium's digital twins?**
They are AI versions of Quantium's leadership team, created to scale coaching capability throughout the organization.

**When does a team member use them?**
The twins come into play before work is presented to executives. They give feedback that the case study describes as consistent and high-quality, and team members use it to improve their work.

**What changed for teams and leaders?**
Ben Chan, Quantium's Chief Operating Officer, said Claude had fundamentally changed the company's approach to coaching and development. He described a benefit for each group: "Teams are getting more frequent, consistent feedback, and our leaders can focus on deeper strategic conversations instead of basic review cycles."

**Did AI also help produce training material?**
It did. The case study says Claude made creating training materials much faster, and gives a new leadership program as its example. The team used AI for two jobs: helping to plan the curriculum and creating content.

**How much time did the leadership program save?**
Development took 32 days instead of 64. According to the case study, the program still met high quality standards.